A craft brewery's supplier already hosts its stock tools on an MCP server, a server that exposes tools at a URL. The brewery's developer was about to hand-write a Go wrapper for each one so that Claude could check hop deliveries.

The MCP connector on the Claude API lets a request name the server instead. It is a beta feature, so in the Anthropic Go SDK the call goes through `client.Beta.Messages.New` with `anthropic.BetaMessageNewParams` and a `Betas` entry:

```go
response, err := client.Beta.Messages.New(ctx, anthropic.BetaMessageNewParams{
    Model:     "claude-opus-5-6",
    MaxTokens: 16000,
    Betas:     []anthropic.AnthropicBeta{anthropic.AnthropicBetaMCPClient2025_11_20},
    // MCPServers, Tools
    Messages: []anthropic.BetaMessageParam{
        anthropic.NewBetaUserMessage(anthropic.NewBetaTextBlock("Which hops ship this week?")),
    },
})
```

Messages and tools use the beta types too. The request also needs both an `MCPServers` entry and a `BetaMCPToolsetParam` in `Tools` that names the same server.